The `each` method of a stream object in the Anthropic Ruby SDK passes events to its block. On a new stream created with `tools:`, two kinds come through: the raw events of the Claude API stream, and helper events. `Anthropic::Streaming::InputJsonEvent`, which carries a fragment of tool input, is one class that a block can test for. In the example, `tools` holds the request's tool definitions and `messages` holds the conversation.

```ruby
stream = client.messages.stream(
  model: :"claude-opus-5-6",
  max_tokens: 64000,
  messages: messages,
  tools: tools
)

stream.each do |event|
  print(event.partial_json) if event.is_a?(Anthropic::Streaming::InputJsonEvent)
end
```